# Two Protections in `/claude-api hillclimb`, and What Each One Covers

An autonomous loop that edits a Claude app and re-runs an eval can go wrong in two ways: it can alter something the owner wanted untouched, or it can alter the measurement. The `/claude-api hillclimb` workflow handles these separately.

| | Off-limits list | Harness gate |
|---|---|---|
| Protects | Parts of the prompt or code that must not be edited | The eval itself |
| Typical entries | A tone requirement, a compliance disclaimer, a contractually required tool | Runner script, grader, any file the eval command executes |
| Nature | Hard constraint on every round's edits | Check made when the runner starts |

The off-limits list is collected even from users who say to change anything that helps, since there is almost always an exception.

For the harness gate, the user names the files, and they are stored in `_state.json` under `harness_paths`, relative to the repository root. The paths here are examples:

```json
{
  "harness_paths": ["eval/runner.py", "eval/grader.py", "eval/scoring_utils.py"]
}
```

Suppose `eval/grader.py` is edited and nobody reviews it. The runner will not start, because a listed file differs from when the user last ran it with `--approve-harness`. The result is a halted round that someone notices, not a quietly different eval.

The gate has a limit. It sees changes only in the files it digests, so an edit to a file left off the list goes undetected. The boundary itself is the session allowlist for the runner command.

The agent loop or harness code is one of the levers a user may put in scope, alongside the system prompt, skill files, tool descriptions, and model or API parameters. When a round edits a file that is also in `harness_paths`, the runner waits for the user's approval.